**Q: Why does the Zoom plugin's S2S OAuth with Redis example subtract 10 from the token's lifetime before caching it?**

That subtraction is a 10-second buffer, and the example says it prevents race conditions. In the Server-to-Server OAuth with Redis example from the partner-built Zoom plugin in anthropics/knowledge-work-plugins, Zoom's token response includes `expires_in`, and the `setToken` helper caches the access token for `expires_in - 10` seconds:

```javascript
const setToken = async (redis, { access_token, expires_in }) => {
  // Cache with TTL (10 second buffer before actual expiration)
  await redis.setex('access_token', expires_in - 10, access_token);
};
```

The Redis key therefore expires 10 seconds before the token's actual expiration. The example lists this among its benefits as "10-second buffer - Prevents race conditions".